Telling one skill apart from another in Terraform requires a unique value, and the human-readable `display_name` label is not unique. The Anthropic Terraform provider (public beta) supplies that unique identifier as `id`, found on every object in the `items` list of the `anthropic_beta_skills` data source. Neither the format nor the length of skill IDs is fixed; both may change over time.

```hcl
data "anthropic_beta_skills" "listing" {}

output "skills_by_id" {
  value = { for s in data.anthropic_beta_skills.listing.items : s.id => s }
}
```